Opportunities that changed stage, new activities logged on accounts a user owns, and contacts or accounts that were updated are the CRM items worth reporting in an activity summary. A knowledge base contributes two more: documents recently updated in relevant collections, and documents newly created in watched areas. These five kinds of activity are what Claude is instructed to pull from those two tools under the digest skill of the Enterprise Search plugin in Anthropic's anthropics/knowledge-work-plugins repository.